When changes touch thousands of applications, the issues worth finding are the ones that show up repeatedly across many of them. Anthropic described an analysis agent built for this purpose: it takes in logs from hundreds of builds, drawn from different sources, and uses multiagent orchestration in Claude Managed Agents to work through batches in parallel, surfacing just the patterns worth acting on. The agent was built by the platform team at Netflix.